**Q: We run with thinking `display` set to `"omitted"`. Can I bolt a silent-step counter onto that without touching the setting?**

**A:** No, the setting has to change. A silent-step counter tallies tool-calling steps in which a Claude agent showed the user nothing, and it decides when to send a reminder. It depends on being able to see progress updates. With `"omitted"`, each `thinking` block is returned empty, so the counter has no way to notice an update and its total comes out wrong. Switch to `"updates"`, where a `thinking` block containing text is a progress update. That value is in beta on the Claude API and needs the header `thinking-display-updates-2026-08-18`. In the Python SDK, pass these to `client.beta.messages.create`:

```python
betas=["thinking-display-updates-2026-08-18"],
thinking={"type": "adaptive", "display": "updates"},
```